Revoking a stolen credential and evicting the thief are separate things in a Claude Console organization. Someone who obtains a Console Admin API key could use the Admin API to send themselves an invitation with the admin role, and their membership would survive the deletion of the key. By default no API key can send invitations, since inviting someone is a sensitive action. This scenario becomes possible when the exception for API keys is active, which is the Security page setting **Allow API keys to perform sensitive actions**.